**Q: I'm building a little transcript viewer for our support bot, which runs on Claude Managed Agents. When I pull the session's events, how do I spot what the customer typed, and where is the text?**

Look for events whose `type` is `"user.message"`. The List Events endpoint of the Managed Agents beta (`GET /v1/sessions/{session_id}/events`) returns them in its `data` array in this shape:

```json
{
  "id": "sevt_011CZkZGPp1iBcp4kaQSihUm",
  "content": [
    {"text": "Where is my order #1234?", "type": "text"}
  ],
  "type": "user.message",
  "processed_at": "2026-03-15T10:00:00Z"
}
```

`id` identifies the event, and `processed_at` is its timestamp. The words are in `content`, which is an array of blocks and not a plain string, so read the `text` field of each text block. To fetch only these events, give the `types[]` query parameter the value `user.message`.